**Q: Product wants "low latency" for the voice-style assistant we're building on the Claude API. Between which two moments do I start and stop the clock?**

Start it when the prompt is submitted and stop it when the generated output is received. For generative AI and large language models, latency is that delay: the time the model takes to respond to a given prompt. A lower figure means a faster response. Your product team has good reason to ask for it, because low latency is crucial for real-time applications, chatbots, and interactive experiences, and an assistant that people converse with falls squarely in that group.